Inside an `advisor_redacted_result` block is the advice that an advisor model produced for Claude Sonnet 5.6 through the advisor tool, which is in beta. That advice is encrypted, which means application code can't read it. Developers migrating from Claude Sonnet 5.5, Claude Sonnet 5, Claude Sonnet 4.6, Claude Haiku 5.5 or Claude Haiku 4.5 should expect this block type in responses that use the advisor tool on the new model.